An engineer adapting a reporting plugin for her company wants to find where the shop-floor map gets its rules, which file defines the data it stores, and what governs its look. In the Claude for Manufacturing plugin, the daily-production-report skill keeps these instructions in its `reference/floor-schematic.md` file, which is loaded at step 9a. That file points to two shared documents by relative path:

```
../../../shared/contracts/floor-layout.md
../../../shared/artifact-style.md
```

The first is the contract for the record that the floor view reads and writes, the stored floor layout. The second holds the house style, and the part that applies is the component named *Floor schematic*. She looks in the contract for the shape of the saved layout and in the style document for the drawing's appearance.